**`runSessionStoreConformance`**

`runSessionStoreConformance` validates a custom `SessionStore` (a transcript storage backend) for the TypeScript Claude Agent SDK. Import it from the vendored `./conformance.ts` and call it inside a `describe` block with a factory and an options object. The factory must return a fresh, isolated store on every call, for example by using a unique table name, key prefix or bucket prefix. `foldSessionSummary`, exported by the SDK package, is needed only if the store implements `listSessionSummaries`.

```typescript
import { describe, test } from 'vitest'
import { foldSessionSummary } from '@anthropic-ai/claude-agent-sdk'
import { runSessionStoreConformance } from './conformance.ts'

describe('MyStore', () => {
  runSessionStoreConformance(async () => new MyStore(/* fresh isolated state */), {
    test,
    foldSessionSummary,
  })
})
```